One day was all the integration took, and the weeks of testing and iteration usually set aside for a new model turned out to be unnecessary. Anthropic's customer case study attributes the skipped testing to the performance of Claude Opus 4.6, which was strong enough from the outset, and notes that the integration was built with the Claude Agent SDK. The team that had this experience works at Anything, a North American app-building startup.